**Q: What do I need to install before starting the "Building with the Claude API" course? I'm working in Jupyter.**

Two Python packages, and one line in a notebook cell installs both:

```bash
%pip install "anthropic<1" python-dotenv
```

The first, `anthropic`, is the Anthropic Python SDK, the library that sends your requests to Claude. Its `<1` suffix pins it to a version below 1, which is the version range that the Claude Academy course uses. Leave that pin in place for the whole course, since newer versions reject settings that later lessons teach. The second, `python-dotenv`, loads values such as your API key from a `.env` file, so the key stays out of your notebook code.